Live sharing is a beta option for Claude dashboards. It works only when the organization allows it and the person sharing turns it on. Once on, everyone able to open the dashboard gets results from the sharer's connection, even people who have no ledger access and people given access later. Viewers can see all that a shared query returns, including data the page doesn't display. They can also alter a query's parameters, and the query keeps running with the sharer's access. Check every chart's query before enabling it.